# Design note: the background check on a private Claude Code marketplace

When background auto-update is on for a private plugin marketplace, Claude Code refreshes the marketplace unattended after a session starts. The refresh has two stages: a check for new commits, then a decision about the local checkout (the clone of the marketplace on the user's machine).

## Stage one: the check

The check uses the git credential helpers the user has configured, and it never prompts. On an SSH remote, a key loaded in `ssh-agent` authenticates it. On an HTTPS remote, a helper that would have to ask the user for something can't answer, so the update fails quietly. The checkout stays where it is and plugins continue from the last synced state.

## Stage two: the checkout

| Result of the check | What Claude Code does |
| :- | :- |
| Checkout is up to date | Leaves it unchanged |
| New commits found | Clones the marketplace again and replaces the checkout |
| Remote unreachable, or authentication failed | Also clones again and replaces the checkout |

A failed re-clone leaves the existing checkout in place. On large repositories the re-clone can time out.

## Skipping the re-clone after a failure

The third row means that a failed check still triggers a clone attempt. A user who doesn't want that attempt sets an environment variable:

```bash
export CLAUDE_CODE_PLUGIN_KEEP_MARKETPLACE_ON_FAILURE=1
```

With it set, Claude Code keeps the current checkout and doesn't try the re-clone when the check can't reach or authenticate to the remote. Plugins keep working from their last synced state.